Mei, a chief of staff, once wrote a morning memo in exactly the style she likes, and the briefings from Claude Cowork don't read like it. She also checks every line because she can't tell which items Claude was unsure about.

Two habits produce a better draft. The first is to drop the memo she likes into the working folder, the folder that Claude Cowork is pointed at, such as Daily. Claude matches the example's structure and voice. The second is to add one instruction to the briefing prompt:

```
flag anything you're not confident about
```

With that line in the prompt, Mei knows where to look first when she reviews the draft.